"Be clear and direct" is a general prompting principle from Anthropic for current Claude models, including Claude 4.6 and later models and Claude Haiku 4.5. These models respond well to clear, explicit instructions, and being specific about output format and constraints can improve results. The principle suggests picturing Claude as a brilliant but new employee who lacks context on your norms and workflows, so a more precise explanation produces a better result.